Reading the logs of a sports desk's match-recap agent, an editor-turned-developer spots a pattern. For each game the agent fetches the score, then the scorers, then the substitutions, then the league table, always small calls in the same order on the Claude API.

Repetitive chains of small tool calls that could run as a single batch are the cue to consider programmatic tool calling. Claude writes one code block covering the whole sequence, and Anthropic's code execution sandbox runs it. That cuts the `tool_result` roundtrips, and the intermediate results stay out of the conversation history.

In a reasonable rollout for a high-volume agent this step comes fourth, after prompt caching on tool definitions, tool search and context editing, and it depends on noticing such chains. The test for the recap agent is whether its calls can run together as one script.